**Q: We're on Canva Pro, not Enterprise. Will the canva-creator skill still drop our text and photos into the designs automatically?**

It won't. Anthropic's canva-creator skill, in the small-business plugin, notes that Pro and Teams have no autofill API, so it takes a different route on those tiers. Claude calls `POST /v1/designs` to create copies, describes the text and image edits for you to apply in Canva, and collects the design IDs back.

Automatic filling is the Enterprise path. There, Claude sends one `POST /v1/autofills` request per candidate design, with the template ID and the field values, and polls all of that calendar row's jobs concurrently.